**Q: Our lab is joining a multi-site study, and I'm unsure what written quality procedures we need. What does the NIH/FDA template in Anthropic's clinical-trial-protocol skill expect?**

The template, in the anthropics/healthcare GitHub repository, says each site, both clinical and laboratory, should have Standard Operating Procedures (SOPs) for quality management. Among other things, they describe how data and biological specimens (when applicable) will be evaluated for compliance with the protocol, ethical standards, regulatory compliance, and accuracy in relation to source documents. They also identify the documents to be reviewed, who is responsible, and the frequency of reviews. Example documents are CRFs (case report forms), clinic notes, product accountability records, specimen tracking logs, questionnaires, and audio or video recordings.